Thirty days is how long the sandbox in which Claude runs server-side code persists on the Claude API. A developer who has Claude build a spreadsheet on Monday can reuse the same environment in a request on Thursday, so the file is still there to revise. Doing so means passing the `container.id` from an earlier response to the later request. These persistent, reusable environments are the containers of the code execution tool.